# Who does what when splitting end-customer traffic into workspaces

On the Claude API, Claude Platform on AWS, and Claude Models on Google Cloud (Anthropic managed), a company offering zero data retention (ZDR) to eligible end customers separates traffic by workspace. The work divides between an organization admin and the engineers.

## The organization admin

- **Creates one workspace per group:** one for eligible end customers and one for those who aren't eligible. Neither group belongs in the Default Workspace. On the Claude API, anyone whose organization role permits API access can use it.
- **Turns on 30-day retention** in the workspace for ineligible end customers.

## Checks before first use

Nothing is inherited from existing workspaces. Review the new workspace's spend and rate limits, plus its data residency settings if you run US-only inference. If your ZDR terms were signed outside the Verification Portal, talk to your account team before any traffic goes through a new workspace.

One warning applies if your Business Associate Agreement (BAA) covers protected health information (PHI) only under ZDR: keep PHI out of any workspace with 30-day retention. For PHI on a model that requires 30-day retention, ask the account team about a separate HIPAA-ready organization, and hold the PHI until they say it's ready.

## The engineers

- **Wire up access.** On the Claude API, a workload needs a credential for every workspace it uses, for example a service account's federated token. On Claude Platform on AWS and Claude Models on Google Cloud (Anthropic managed), the request names its workspace instead.
- **Prove the routing on the Claude API.** Send one request through each workspace and compare the `anthropic-workspace-id` response header with that workspace's ID. While ZDR access is still off, pick a model that doesn't require data retention.